`helm.valuesObject`, inside the `source` block of an Argo CD Application, is where the values for the Claude Enterprise MCP tunnel chart go. Add them there before you sync. When those values are reused and contain `setup.skip: true`, change that setting to `false` for the sync that installs the stack.